**New git commands at session start on a self-hosted runner**

Starting a session on a Claude Code self-hosted runner involves a set of git commands, and that set changed on December 9, 2026, in version 2.1.341. Examples of the new ones are fetches into `refs/worktree/` and the commands `version`, `for-each-ref` and `symbolic-ref`. An operator who wraps `git` has to make sure the `git` wrapper allows these new commands.